Approve Spend Limit Increase Request and Deny Spend Limit Increase Request are two endpoints in the Claude API's beta Spend Limits API. Each acts on a pending spend limit increase request, identified by `{spend_limit_increase_request_id}`, and each is a `POST`. Their paths are identical except for the last segment: `/approve` approves the request and `/deny` denies it.

```
POST /v1/organizations/spend_limit_increase_requests/{spend_limit_increase_request_id}/approve
POST /v1/organizations/spend_limit_increase_requests/{spend_limit_increase_request_id}/deny
```